**I'm trying out the Windows (alpha) support in Anthropic Sandbox Runtime (srt). When it lets sandboxed commands read my user profile, what does it hold back?**

The profile read grant in srt has two kinds of exclusions. The first kind is protected paths: locations that hold credentials, keys or tokens. These are never granted, and the sandbox group is also denied on them explicitly. The second kind is a location that is left ungranted but not closed, and that location is `%LOCALAPPDATA%\Temp`. Nothing in it becomes readable through the grant, but it carries no deny. The practical difference is that a protected path is actively shut, while the temporary directory is simply left out.